**`SessionMessage.parent_agent_id`**

`parent_agent_id` is a `string | null` property on the `SessionMessage` items that `getSessionMessages()` returns in the TypeScript Agent SDK. For a message from a nested subagent, meaning one spawned by another subagent, it holds the `agentId` of the subagent that did the spawning. It is `null` for main-session messages, for messages from top-level subagents, and for older sessions. The property requires Claude Code v2.1.202 or later.

```typescript
import { getSessionMessages } from "@anthropic-ai/claude-agent-sdk";

async function show(sessionId: string) {
  for (const msg of await getSessionMessages(sessionId)) {
    console.log(msg.uuid, msg.parent_agent_id);
  }
}
```